**Making a web request from a Claude Code mod**

The hooks module of a Claude Code mod has no network access of its own, so a request to an `http` or `https` address goes through the mods API, which hooks receive as `$`. The response comes back as `{ status, ok, headers, text }`, and it arrives only after the body is read. The method that does this is `fetch(url, init)` in the `$.http` namespace.

```javascript
// Inside a hook
const res = await $.http.fetch(url, init)
if (!res.ok) $.ui.toast('Request returned ' + res.status)
```